# How to use a single-repository SSH key on a Claude Code self-hosted runner

Credentials placed in a runner image reach every session that the image runs, so per-session tokens are the better route for Claude Code self-hosted environments (public beta on Team and Enterprise plans). When image-level configuration can't be avoided, for example for a read-only deploy key, keep the scope as small as your git host allows. Three mechanisms fit: an SSH deploy key restricted to one repository with a `url.<base>.insteadOf` rewrite, `GIT_SSH_COMMAND` pointing at a narrowly scoped key, and a `credential.helper` returning a minimally scoped token. These steps combine the first two.

1. Create a deploy key on your git host that is limited to the one repository.
2. Rewrite that repository's HTTPS URL to SSH and tell git which key to use:

   ```dockerfile
   RUN git config --system url."git@github.com:acme/app".insteadOf "https://github.com/acme/app"
   ENV GIT_SSH_COMMAND="ssh -i /opt/runner/deploy_key"
   ```

3. Confirm that the connection works without input. For its built-in clone and fetch, the runner appends `BatchMode=yes` to your `GIT_SSH_COMMAND`, so nothing can ask for a passphrase or a host confirmation. It also sets `GIT_TERMINAL_PROMPT=0` and `GCM_INTERACTIVE=never`, which rule out a username and password prompt and a Git Credential Manager dialog. None of these settings is passed into the session's environment.
4. Protect the files. The runner's own git runs the program named in `GIT_SSH_COMMAND` whenever it clones or fetches. Keep that program, and every key or file on its command line (here `/opt/runner/deploy_key`), in a location that sessions can't write to. A program named in `GIT_ASKPASS` needs the same protection.